A freelance Node developer has tests starting in the background whenever Claude Code changes a file, but they also run for README edits, and Claude never hears the outcome. He needs a script that filters files and reports back.

In Claude Code, a command hook receives JSON input on stdin. This script, registered as a `PostToolUse` command hook with `"async": true`, reads the path, exits 0 for anything other than `.ts` or `.js`, and runs `npm test`:

```bash
#!/bin/bash
INPUT=$(cat)
FILE_PATH=$(echo "$INPUT" | jq -r '.tool_input.file_path // empty')

if [[ "$FILE_PATH" != *.ts && "$FILE_PATH" != *.js ]]; then
  exit 0
fi

RESULT=$(npm test 2>&1)
EXIT_CODE=$?

if [ $EXIT_CODE -eq 0 ]; then
  MSG="Tests passed after editing $FILE_PATH"
else
  MSG="Tests failed after editing $FILE_PATH: $RESULT"
fi
jq -nc --arg msg "$MSG" '{hookSpecificOutput: {hookEventName: "PostToolUse", additionalContext: $msg}}'
```

The last line prints the JSON response. Claude receives its `additionalContext` on the next conversation turn, and the text doesn't appear in the terminal.